Marcus runs marketing for a fitness app and has booked half an hour with a lawyer about a new product name. He doesn't want to spend that time explaining background.

When the user's Role is Non-lawyer, the `clearance` skill in the ip-legal plugin of Anthropic's claude-for-legal repository tells Claude to generate a 1-page brief to bring to an attorney. The skill, a first-pass trademark triage, presents the brief as a way to cut the time the conversation takes. The page covers six things:

- the proposed mark
- the goods/services and classes
- the knockout issues, if any (intrinsic bars such as a generic or descriptive mark)
- the similar marks surfaced, if any
- what was and wasn't searched
- the three questions to ask the attorney

The brief comes with a warning that the triage is not legal advice.